**Q: I've always left the version off npx packages so I get the newest build. Any reason to do it differently for the Filesystem Server in Claude Desktop?**

Yes. For this local Model Context Protocol (MCP) server, always specify an exact version in `claude_desktop_config.json`. A pin is the version number attached to the package name in the `args` array:

```json
"@modelcontextprotocol/server-filesystem@2.4.1"
```

Look at the npm page for `@modelcontextprotocol/server-filesystem` to find the current version, and update the pin when a security fix is released. Keep one limit in mind: the pin fixes the version of the Filesystem Server package itself and doesn't cover the package's dependencies.